Patent drafters at a small firm rely on a 3,000-token claim-writing guide that goes out with every request. On Claude Opus 4.6 it was never reused at the cheaper rate, and the developer wants to know which Opus version would change that.

Claude prompt caching stores a prompt only if it reaches the model's minimum length, and across the Opus family that minimum differs:

- 512 tokens: Claude Opus 5.6, Claude Opus 5.5, Claude Opus 5
- 1,024 tokens: Claude Opus 4.8, Claude Opus 4.1
- 2,048 tokens: Claude Opus 4.7
- 4,096 tokens: Claude Opus 4.6, Claude Opus 4.5

The 3,000-token guide falls short on Opus 4.6 and 4.5, where a prompt marked with `cache_control` is processed uncached with no error. It clears the bar on Opus 4.7, 4.8 and the 5-series. On Anthropic-operated platforms, Opus 4.1 is retired and Opus 4.5 is deprecated.